**The `thinking` text in my responses is empty, so sending those blocks back costs basically nothing, right?**

That assumption is wrong. When a model keeps a thinking block in the context, the Claude API counts it at the length of the full reasoning, whether or not any `thinking` text is visible to you.

A measured case on Claude Opus 5.5, which keeps thinking from all earlier turns by default, shows this. The first request used 64 input tokens and produced 505 output tokens, of which 163 were hidden thinking. The follow-up request came to 583 input tokens. The first exchange totals 569 tokens (64 plus 505) only with the 163 hidden tokens included, so they were carried into the second request's input.